**How a user can tell whether a plugin is still in use**

Usage of a Claude Code plugin is recorded locally for each person who installed it, so the person's own Claude Code can show whether the plugin still gets used. The user opens a session on their machine and enters a command at the Claude Code prompt. Four commands carry this information:

```text
/plugin
/skill-doctor
/doctor
/usage
```